**`computer_toolset_20260801`**

`computer_toolset_20260801` is the `type` of the computer toolset in the Claude API's beta Messages API, and its schema object is `BetaComputerToolset20260801`. The toolset is a single entry in `tools[]` that declares the whole computer tool family. It carries no `name` field, which separates it from the single computer tool, whose definition includes `name: "computer"`. The minimal entry is just the type:

```json
{
  "type": "computer_toolset_20260801"
}
```